# Troubleshooting notes: message content and `tool_result` blocks in the Claude Messages API

**Background.** Message content in the Claude Messages API has the type `MessageContentParam`, which takes one of two forms: a string, or an array of `ContentBlockParam` objects. Two situations call for knowing exactly what those arrays contain.

**Situation 1: an image or document failed.** Two error details objects report such failures. `MediaDownloadFailedErrorDetails` has `error_code: "media_download_failed"`, and `MediaProcessingFailedErrorDetails` has `error_code: "media_processing_failed"`. Each includes `paths`, an array of strings:

```json
{
  "error_code": "media_download_failed",
  "paths": ["messages.0.content.1", "messages.0.content.1.content.0"]
}
```

The strings in this illustration are the two example paths from Anthropic's reference. The first form points to a block in a message's content. The second goes one level deeper, to a block held within a `tool_result` block. The array covers every image or document block you sent that failed with that particular code, nested blocks included, and it follows the order in which you sent them.

**Situation 2: a tool call is still running.** `WaitTool20261101` is the tool the model calls when nothing remains to do until a running tool call has a result. Check `messages` for a `tool_result` whose `status` is `running`, or for a later result belonging to the same call. If either is present, the request must declare the wait tool. The reference advises declaring it earlier, in the conversation's first request, so that `tools` does not change partway through. The API itself does not wait after a `wait` call, and the follow-up request has to answer that call with a `tool_result` of its own.